`Error: Input must be provided either through stdin or as a prompt argument when using --print` can appear in Claude Code even when `--print` was never typed. Bare `claude` starts the interactive UI only if stdout is a terminal. With stdout redirected, or in a console that isn't a real terminal, such as PowerShell ISE and some IDE output panes, `claude` runs non-interactively. That mode is the one `claude -p` uses, and it requires a prompt, which explains why the message names the flag.